To make a component appear after an action runs in the email-agent demo (anthropics/claude-agent-sdk-demos), the TypeScript handler states which component to show and which UI state it displays. In the demo's example, `componentId` is the key registered in `componentRegistry`, `stateId` is the UI state template's `id`, and `instanceId` is built from `Date.now()`. These values form an entry in `components`, returned with `success` and `message` as the handler's `ActionResult`.

```typescript
return {
  success: true,
  message: `Added "${params.name}"`,
  components: [{
    instanceId: `comp_${Date.now()}`,
    componentId: 'my_component',
    stateId // 'my_state'
  }]
};
```